`marketplace_id`, `plugin_id`, `plugin_version`, `plugin_version_id` and `scan_id` identify the target of a `claude_plugin_security_scan_override_updated` activity in the Claude Compliance API, the event written when an administrator's allowance of a plugin version over its security scan is recorded or revoked. `plugin_version` is the version as the security scan reported it, while `plugin_version_id` is the identifier of that plugin version. `scan_id` is the security scan whose verdict the decision applies to. All five are strings.